`run_cell` is an example wrapper in `sweep.md`, a reference file of the eval-audit-and-sweep skill from Anthropic's "Picking the Right Model" Code with Claude workshop (repository anthropics/cwc-workshops). It runs one sweep cell, meaning one combination of model, thinking and effort, over a list of examples. For each example it measures duration with `time.monotonic()`, adds up input and output tokens, and counts the judge's passes. The file says to adapt it to the user's framework and not copy it verbatim.

```python
def run_cell(model, thinking, effort, examples, run_one, judge, price):
    passes, in_tok, out_tok, secs = 0, 0, 0, 0.0
    lats = []
    for ex in examples:
        t0 = time.monotonic()
        pred, usage = run_one(ex, model=model, thinking=thinking, effort=effort)
        dt = time.monotonic() - t0
        secs += dt; lats.append(dt)
        in_tok += usage.input_tokens
        out_tok += usage.output_tokens
        passes += judge(pred, ex.expected)
    cost = in_tok / 1e6 * price[0] + out_tok / 1e6 * price[1]
```